A prolific web designer has several hundred projects on claude.ai/design. On the Artifacts page in Claude she sees many of them listed, assumes they've already come over, and is puzzled that her oldest ones are missing.

Being listed doesn't mean they have moved. Until they're moved, projects stay in standalone Claude Design and keep working until it closes on December 14, 2026. The Artifacts page in Claude lists up to 300 of her most recent ones, and clicking one opens it in the standalone version. Older projects beyond that limit are still in the standalone version.

A project becomes an artifact only when it's moved. To move several at once, she can click "Move" in the "Claude Design lives here now" banner, or "Move your projects" above her list, on the Artifacts page in Claude on the web.